A freelancer builds invoices two ways: a nightly Node.js job writes them to disk, and a web page lets clients generate their own. She wants to know whether the Word-building code can be shared and what changes at the saving step.

With the `docx` JavaScript library, as shown in the docx-js.md tutorial from the Resume Generator demo in Anthropic's claude-agent-sdk-demos repository, building the document is the same in both places. A `Document` holds `sections`, and each section lists its content in `children`. Only the `Packer` call that produces the file differs: `toBuffer` for Node.js, whose result is written with `fs.writeFileSync`, and `toBlob` for the browser, which her own download logic then handles.

```javascript
const doc = new Document({ sections: [{ children: [/* content */] }] });
Packer.toBuffer(doc).then(buffer => fs.writeFileSync("doc.docx", buffer)); // Node.js
Packer.toBlob(doc).then(blob => { /* download logic */ }); // Browser
```